The head of IT at a commercial printing shop asks for two separate lists: Claude security settings that meet the recommendation, and settings that fall short where someone accepted the risk. The developer's query groups on `rating`, and both kinds land in one pile.

In Security posture results from the Claude Compliance API, `rating` is a control's result and `status` is the reason for it. An example response shows the difference:

| `id` | `current_value` | `desired_state` | `status` | `rating` |
| --- | --- | --- | --- | --- |
| `sso_enabled` | On | On | `passed` | `passed` |
| `directory_sync_enabled` | Off | On | `failed_check_accepted_risk` | `passed` |

Directory sync has an attestation (a recorded sign-off) whose `state` is `in_force`. The automatic check fails, an accepted risk is in effect, and the rating is `passed`. Selecting controls whose `status` is `failed_check_accepted_risk` produces the second list.